# Moving a compacting chat from `create` to `stream` in Python

Suppose a support assistant on `claude-opus-5-6` already uses threshold compaction, the beta Messages API feature that summarizes older turns when input tokens reach a threshold. It calls `client.beta.messages.create`, and replies should now appear as they are written. The move takes four steps.

**Step 1: swap the call.** Use `client.beta.messages.stream` as a context manager, with the same `betas` and `context_management` arguments.

**Step 2: dispatch on `event.type`.** A `content_block_start` event reports the kind of block in `event.content_block.type`, either `"compaction"` or `"text"`. A `content_block_delta` event reports `"compaction_delta"` or `"text_delta"` in `event.delta.type`.

**Step 3: read the right field.** Summaries are in `delta.content`; reply text is in `delta.text`.

**Step 4: rebuild the assistant turn.** There is no `response` object any more, so take the accumulated message from `stream.get_final_message()` and append its `content`.

```python
def send(client, messages, user_text):
    messages.append({"role": "user", "content": user_text})
    with client.beta.messages.stream(
        betas=["compact-2026-01-12"],
        model="claude-opus-5-6",
        max_tokens=16000,
        messages=messages,
        context_management={"edits": [{"type": "compact_20260112"}]},
    ) as stream:
        for event in stream:
            if event.type == "content_block_delta":
                if event.delta.type == "text_delta":
                    print(event.delta.text, end="", flush=True)
                elif event.delta.type == "compaction_delta":
                    summary_chars = len(event.delta.content or "")
        message = stream.get_final_message()
        messages.append({"role": "assistant", "content": message.content})
```

One rule survives the migration unchanged: the `compaction` block has to go back to the API on later requests, or the conversation cannot continue from the shortened prompt. Appending the whole content list satisfies it. Because every turn goes through `send`, each follow-up also carries the `compact-2026-01-12` beta and the `compact_20260112` edit.